**Q: I assumed the Claude for Manufacturing floor map caps availability at 100%. Does it? Also, what does "provisional" on a machine mean?**

It does not cap it. In the `daily-production-report` floor schematic, availability above 100% is shown, not clamped: the cell prints the figure as it is. The machine's fill colour follows OEE (overall equipment effectiveness), not the availability figure.

"Provisional" marks a machine whose figures rest on a normalization that has not been approved. The skill files this rule under provisional matches. The schematic uses the same "provisional" marking as the report's tables do.